**Admin checklist for rolling out Claude Code 2.1.345 (December 10, 2026)**

1. **Register the redirect address first.** This release added Workforce Identity sign-in for Vertex AI to `/login`, for organizations managed in Anthropic's Enterprise Admin Console. Workforce Identity admins had to register the redirect address that ends in `/gateway-sign-in/callback` with their identity provider before people updated. Without it, those people couldn't sign in.

2. **Validate managed sandbox settings.** Since 2.1.283, a managed `sandbox` setting with an invalid value has had consequences: it can restrict commands or keep Claude Code from starting, where earlier it was ignored. The 2.1.345 notes marked this as breaking. Run `claude doctor` on a test machine, which lists most of these values.

3. **Decide what the model list shows.** On Bedrock and Vertex, `/model` began to also list versions older than the one pinned with a setting such as `ANTHROPIC_DEFAULT_OPUS_MODEL`. A pin therefore didn't hide older versions. If you want a specific list, define it with the `modelPicker` setting.

4. **Correct onboarding instructions.** The sign-in commands are `claude auth login` and `claude auth logout`. In 2.1.345, typing `claude login` or `claude logout` stopped starting a session and pointed the user to those two commands instead.

5. **Review Slack plans.** The same notes moved Claude Tag in Slack from beta to generally available on Team and Enterprise plans. Internal guidance that still calls it a beta can be updated for organizations on those plans.

Step 1 is the one that has to be finished before people update.